A hotel's housekeeping agent worked well in demos. In daily use the connection sometimes drops, the server gets redeployed, and one failing room-status lookup brings the whole handler down.

These are known limits of the basic Claude Managed Agents (beta) loop for custom tools, the tools a client executes itself. That loop opens one stream and awaits each call inline. It doesn't handle dropped streams or process restarts, and it stops on a tool error or a failed send.

The reference custom tool loop for TypeScript handles all of these. It keeps each call's state from the session's own events, so it can reconnect or restart. It also answers calls side by side and retries failed sends. It needs `@anthropic-ai/sdk` 1.19.0 or later, and the `user.message` is sent before it starts. A tool that was running when the process died runs again, so the tools must be safe to repeat.